**How to handle the blocking countdown in Claude Code auto mode**

Auto mode lets a classifier model review Claude's actions in your place. After the classifier blocks three actions in a row, you may see this message:

```
Claude Code will automatically block this request
```

That message starts a timer, and you have two minutes to answer.

**Hold the prompt if you need time.** Press the Up or Down arrow key. The prompt then keeps waiting while you consider the request.

**Know what happens if you don't respond.** Once the two minutes are gone, Claude Code blocks the action and Claude carries on working. Outside Code Mode, the next prompt in the same run of blocks waits until you answer it.

**Recover an action that timed out.** Open `/permissions`, go to the **Recently blocked** tab, and approve the action there so that Claude may retry it. This tab is also where you deal with an ordinary single block: when the classifier blocks an action, Claude Code can notify you and lists the action on **Recently blocked** for approval.

**Expect the countdown even after a mix of activity.** You might see the message although Claude did successful work between the blocks. In terminal sessions with the countdown, reading files doesn't interrupt a run of blocks, and neither does running a command that your allow rules cover. A block, a file read, a second block, an allowed command and a third block still add up to three in a row.